**I'm new to this and spend a lot of my day clicking through Adobe Experience Manager screens. If I add the AEM plugin to Claude, is it true that I can just say what I want done to a page?**

That matches what the plugin's Claude marketplace listing says. According to the listing, the Adobe Experience Manager (AEM) plugin works "simply by describing what you need instead of navigating the user interface." It names four actions for pages and content fragments: create, edit, search and publish. So a request to find a content fragment, edit a page or publish one would be put to Claude as a description. The listing also states that all changes respect your AEM permissions.